**Q: My MCP server called `widgets` stopped loading in Claude Code cloud sessions. Would renaming it to `widgets_` fix it?**

No, `widgets_` fails as well. Claude Code 2.1.285 (September 29, 2026) reserved the MCP server name `widgets` in cloud sessions and on self-hosted runners. In those two environments, your own server no longer loads under that name or under a close spelling of it, and `widgets_` is exactly such a spelling.

The fix is to rename the server, choosing a name that is clearly different from `widgets`. The reservation was announced for cloud sessions and self-hosted runners, so review the MCP configuration that you use in both places.